**Q: We're building a .NET app and I'm fighting with login flows and tokens all week. A coworker said the Duende Agent Skills plugin only handles IdentityServer setup, so it wouldn't help with the rest. True?**

Your coworker has it too narrow. According to its listing in the Claude plugin marketplace, Duende Agent Skills (`duende-skills`) covers six areas, and IdentityServer is one of them. The others are OAuth/OIDC protocols, token management, ASP.NET Core authentication and authorization, BFF patterns, and secure identity architecture. Token handling and ASP.NET Core sign-in and access control both fall inside that stated scope. The plugin delivers this coverage as Duende development skills and agents for Claude Code.